Amélie writes long, detailed prompts in Claude Code and types fast. To catch typos, she drafts each prompt in a text editor first and then pastes it into the terminal, which slows her down.

Claude Code's `spellcheck` setting removes the detour. It underlines misspelled words directly in the prompt input. The feature relies on a spell checker that you install yourself, so Amélie needs one on her machine in addition to the setting.

The key has a limited scope: user or managed settings only. For Amélie that means adding it to `~/.claude/settings.json`, unless her organization deploys it through managed settings. It can't go in a repository's project file, `.claude/settings.json`, or in the local file, `.claude/settings.local.json`, so a teammate can't switch it on for her through the shared project settings.